A `400` during the clearing step of a Slack settings sync can come from one setting that refuses to be reset. Most Claude Tag settings return to their inherited value when set to `null`, but the one that governs how Claude participates in a channel does not. That setting is the reply mode. A sync script built on the beta Claude Tag API, which only Claude Enterprise organizations can use, should skip it whenever the repository has no value for it and send it only when a value is declared.